**Following one request through the Anthropic TypeScript SDK**

Consider a Messages call that carries one field the SDK's types don't list:

```typescript
const message = await client.messages.create({
  max_tokens: 1024,
  messages: [{ role: "user", content: "Hello, Claude" }],
  model: "claude-opus-5-6",
  // @ts-expect-error baz is not yet public
  baz: "undocumented option"
});
```

**In the editor.** The comment tells TypeScript to expect an error on the `baz` line, so the file compiles.

**Building the request.** Nothing in the SDK compares the object against its type at runtime. An extra parameter normally travels in the body when the method is `POST` and in the query when it is `GET`. It would vanish without warning on a `DELETE`, or on a call that has no query or body parameters of its own.

**Sending.** The SDK calls a `fetch` function. By default a global one must be defined. An application can polyfill `globalThis.fetch`, pass its own with `new Anthropic({ fetch })`, or keep the existing function and adjust it with `RequestInit` values in `fetchOptions`.

**Tracing.** If the application has registered an OpenTelemetry tracer provider, this request yields a span, as each request the SDK sends does. Those spans can be forwarded to an observability platform.

**Logging.** At `logLevel: "debug"`, with no custom logger, output goes to `globalThis.console`, headers and bodies included. Node.js and Bun abbreviate nested values, so the conversation prints as `[Array]` under `messages`. Sensitive data in bodies might be visible at this level.

**Receiving.** Should the API's response contain properties that the types don't describe, they arrive intact: the SDK doesn't validate them and doesn't remove them. Read one by casting `message` to a type that includes it, or by placing `// @ts-expect-error` above the access.